**Onboarding memo: where the HTTP layer sits in our Claude API integration**

Welcome to the team. Our Java services call Claude through the Anthropic Java SDK, and you will see three artifact names in dependency reports.

`anthropic-java` is the one in our build files. It contains no logic itself; it depends on the other two and exposes their APIs. `anthropic-java-core` holds the SDK's core logic and has no dependency on OkHttp, the HTTP library behind the default client. `anthropic-java-client-okhttp` is the part that does depend on OkHttp. This arrangement lets a project replace the default HTTP client without taking on unnecessary dependencies.

The class names follow the same division. The core artifact supplies `AnthropicClient`, `AnthropicClientAsync` and their implementation classes, and all of these can work with any HTTP client. The OkHttp artifact supplies `AnthropicOkHttpClient` and `AnthropicOkHttpClientAsync`. Our convention is to mention the OkHttp names only where a client is built and to type everything else as `AnthropicClient` or `AnthropicClientAsync`.

While exploring the builder you will find three HTTPS/SSL methods. Their use follows this pattern, where the three arguments are objects the application provides:

```java
import com.anthropic.client.AnthropicClient;
import com.anthropic.client.okhttp.AnthropicOkHttpClient;

AnthropicClient client = AnthropicOkHttpClient.builder()
    .fromEnv()
    .sslSocketFactory(yourSSLSocketFactory)
    .trustManager(yourTrustManager)
    .hostnameVerifier(yourHostnameVerifier)
    .build();
```

None of our services call them, and most applications shouldn't. The system defaults come with special optimizations, and modifying the implementations can forfeit them. Please explain the need in the pull request if you ever add one of these calls.